**Q: Changed my `--append-system-prompt` text, ran Claude Code with `--continue`, new instructions ignored. Bug?**

That is the default behavior. Claude Code records the system prompt on a conversation's first request and keeps using it when you return with `--continue` or `--resume`. Take this pair of launches:

```bash
claude --append-system-prompt "Always use TypeScript"
claude --continue --append-system-prompt "Always reply in French"
```

The second launch still runs on the recorded prompt with the TypeScript rule. The French instruction takes effect in one of two cases: the conversation gets compacted, or you start a new conversation with that flag. Changed text in `--system-prompt` or the file forms of these flags is delayed the same way. If you need edits to apply on the next request, add `--system-prompt-snapshot off`, which makes Claude Code rebuild the prompt every time.